**Q: Staircase walk for Claude model and effort: which axis is which, and where's the starting cell?**

Rows hold model tiers, ordered by capability with the strongest on top. Columns hold effort notches, running from low on the left to high on the right. You enter at the top-left corner, meaning the top tier at low effort, and move monotonically from there, so the path never doubles back. The cell count is roughly tiers plus effort notches instead of tiers times effort notches. With four tiers and three notches, for example, expect around seven cells where a full sweep needs twelve. The skipped cells are the expensive corner of the grid. Set your quality floor before you start, since the walk follows the boundary it defines.